**Q: EFS eligibility list: when do we get access, and how often should we fetch it?**

Access to Anthropic's eligibility list for Enterprise Frontier Safeguards (EFS) depends on two conditions: your platform has been approved, and it has accepted the EFS terms. With both in place, the list becomes available to you.

Fetch it per version. Download each version of the list one time and store that version's ID, and work from the newest version when you onboard a customer. There's no need to download it again for every customer you check.

If you've handled zero data retention (ZDR) before, the mechanics will be familiar, since the requests that download the EFS eligibility list are the same ones used for ZDR.